# Briefing: Where Duvo's €2.8M+ Figure Comes From

**Headline.** Anthropic's case study reports that Duvo, a startup building AI agents on Claude, captured €2.8M+ in annualized savings within three months for its customer Rohlik Group, an online grocer. The savings came from processes that had never been systematically run. Olin Novák, Rohlik's CRO, said the initial result came from one process and added, "We're now running dozens."

**The type of work involved.** Duvo calls such processes "abandoned work." Operations teams have time for their top 20 suppliers and the most urgent issues, and hundreds of smaller actions in the long tail go untouched. The processes are worth millions, yet nobody runs them because the day has too few hours.

**What an agent does.** A single Duvo agent run might begin by logging into a supplier portal and extracting delivery status for 50 purchase orders. It might then cross-reference the results against SAP, identify discrepancies, and check contract terms before deciding whether to escalate or auto-correct. Sending follow-up emails and logging the outcome complete the run, all within one session.

**A second result at the same customer.** The case study also reports that Rohlik's annual supplier negotiations were shortened by one month. Approximately 80% of that process was automated, from preparation through contract generation to ERP write-back, meaning the entry of results into the enterprise resource planning system.

**Reading the numbers.** The €2.8M+ is an annualized amount captured over three months, and both it and the negotiation figures apply to Rohlik Group specifically.